Before fetching any addresses from TRES Finance, Claude is instructed to confirm that the session is active and to record the organization's name. It does both by calling `get_viewer`, which takes no arguments here. The GraphQL queries themselves run via the `execute` tool on the user-tres-finance MCP server. These are the connection rules of the `tres-export-3rd-party-contacts` skill from the TRES Finance plugin for Claude Code.